While tracing a bug, a contributor named Hana notices that live updates are not reaching the browser page her command-line tool serves. She needs to know which Go file defines the messages the page relies on.

In anthropics/anthropic-cli, the repository of the `ant` CLI for the Claude Platform, the browser viewer served by `ant beta:sessions connect --web` expects three things from the CLI process: the injected config, the SSE (server-sent events) frames, and the send bodies. Together they form a wire protocol, and it is implemented in two files:

- `internal/sessions/web/server.go` handles the config and the send bodies.
- `internal/sessions/web/hub.go` handles the SSE frames.

Since the viewer's own code is not in the repository, these files are where the protocol can be read. For anything about SSE frames, Hana opens `hub.go`; a config or send-body question leads to `server.go`.